Beside the number of cases for each variant, a `/claude-api build-eval` report prints how many errors occurred, so failed attempts stay visible to anyone reviewing a Claude app's results. The details behind that figure are kept one attempt per line: why it failed (the failure class), how many times it was retried, and, if the API call finished, the `model` and `usage` of that call. A grader crash after a completed call would include those last two. The file holding these lines is `errors.jsonl`.